Keeping a quiet response stream open through a load balancer depends on one comparison: the balancer must tolerate idleness for longer than the gap between the Claude apps gateway's keepalive pings. Sixty seconds, the ALB default, satisfies it. The load balancer setting to check is the idle timeout. One caveat applies to gateway versions before v2.1.229, which stay silent during quiet periods on upstreams other than `provider: anthropic`, so operators update those gateways or raise the timeout.